A Claude Tag pipeline, meaning the scripts or Terraform configuration that call the Claude Tag API (beta, Claude Enterprise organizations only), can look for drift in Claude Tag Bundles, which give Claude access to things such as repositories. For each Bundle it compares four things with what it set: repositories, plugins, credentials, and domains. The comparison detects some of the Bundle changes that Claude Tag read-only mode allows, but not all of them.